**Q: Does listing our domains in `allowedEgressHosts` block every other host in Code sessions?**

Not completely. In Claude Desktop on 3P, `allowedEgressHosts` is applied to Code sessions as managed policy, which a separately deployed Claude Code policy can replace. It produces a network sandbox restricted to your hosts, the `allowManagedDomainsOnly` setting, and `WebFetch` allow rules for the same hosts.

Several limits apply. The `WebFetch` allow rules don't block other hosts. Entries that are objects can apply differently. The network sandbox doesn't run on every device, and even where it runs, hooks, local MCP servers, mods, and other processes run outside it.